One correlation-table row in the On-Call Kit's fictional example merge-queue reference (Anthropic's anthropics/oncall-kit) covers capacity. When wait time is elevated across the board and runner queue age is elevated too, the usual cause is capacity, not the merge queue. The prescribed response is to route the problem to runner-infra, load `runner-infra.md`, and leave the queue untuned. In the example's invented history the pattern was seen twice, in INC-109 and INC-121.